Automated pull request reviews are available to teams whose repositories are on a self-hosted GitHub Enterprise Server instance, with no difference from what github.com users get. The configuration matches github.com's as well. These reviews come from Claude Code's Code Review, which is enabled for such repositories on the **Claude Ship** page of **Organization settings**. Connecting GitHub Enterprise Server to Claude Code is available on the Team and Enterprise plans.